**Someone's email changed and their Claude Desktop usage history split in two. Is there a stabler ID in gateway telemetry?**

Use `enduser.sub`. Claude Desktop and Cowork telemetry from sessions signed in through the Claude apps gateway carries this attribute, which holds the `sub` claim your identity provider issues for the user. It stays the same when the person's email address changes.

The gateway server must run Claude Code v2.1.274 or later to provide it. The gateway also leaves `enduser.sub` off when the subject is longer than 255 characters once percent-encoded, or when it contains a space, a character outside printable ASCII, or one of `,` `;` `=` `\` `"` `%`.